**Step 5: Refactor and enhance with Claude Code**

Step 5 of the test-driven development example in Anthropic's guide "Scaling agentic coding across your organization" is titled "Refactor and enhance with Claude Code". Its prompt makes three requests about the sample authentication system: a review for security improvements, rate limiting for login attempts and enhanced error handling. One condition applies, which is that the existing tests must remain compatible.

```
claude-code --task "Review the authentication system for security improvements, add rate limiting for login attempts, and enhance error handling. Maintain all existing test compatibility"
```